**The `streaming`, `elicitation`, and `subscriptions` examples**

`streaming`, `elicitation`, and `subscriptions` are examples under `examples/` in the MCP TypeScript SDK repository, modelcontextprotocol/typescript-sdk. Each is a runnable server and client pair. The `streaming` example shows how to report progress, send log messages, and handle cancellation in long-running tools. In `elicitation`, a server asks the user for input mid-call. The `subscriptions` pair demonstrates notifying subscribed clients when resources change. Anthropic's mcp-builder skill links all three from its Node/TypeScript SDK v2 guide.